# Onboarding Q&A: Joining a Team That Builds on the Claude API

**Our services are written in TypeScript and C#. Does Claude Platform have libraries for both?**

Yes. Claude Platform publishes client SDKs, also called client libraries, for Python, TypeScript, C# and further languages. The quickstart also contains programs in Java, PHP, Ruby and Rust. The Client SDKs page leads to the reference documentation.

**How do I authenticate on my laptop?**

Signing in with the `ant` CLI is the recommended method for local development:

```bash
ant auth login
```

A browser opens. On the first sign-in you select an organization, if you belong to several, and then a workspace. From then on the SDK and the CLI use those credentials automatically, unless `ANTHROPIC_API_KEY` is set.

**Our tests run in CI. Should they use the same sign-in?**

Code that runs in CI, or on a server with an identity provider, should use Workload Identity Federation instead.

**Are those the only two methods?**

No. The Authentication page compares four: CLI sign-in, Workload Identity Federation, App Attest and API keys. An API key goes into an environment variable that the SDK and the CLI read automatically:

```bash
export ANTHROPIC_API_KEY="sk-ant-..."
```

This command sets the key for the current shell session only.

**I work on Windows with WSL. Is there a catch?**

If you sign in with the CLI inside Windows Subsystem for Linux, run your code there too, so that it finds your sign-in.

**My first call returned an answer. What comes next?**

Study the Messages API patterns. The quickstart recommends them as the following step, since they appear in every Claude integration.